Remote Control and a cloud session are Claude Code's two ways to keep a long task moving after you leave your desk. With either one, you can check progress and answer Claude's questions from a phone or a browser. The difference lies in where the work runs: Remote Control keeps the session on your own machine, while a cloud session runs it on cloud infrastructure. That location determines what Claude can reach during the task and what happens once you close your laptop.